A product lead at a fitness app company asks an AI tool for a requirements document and gets a generic template, with no trace of her usage numbers or customer feedback. She wonders what would have to change.

Anthropic's guide "How teams at Anthropic use Claude Cowork" says that before Claude Cowork, Claude couldn't help with core product management work such as strategy, roadmaps and PRDs (product requirements documents) because it lacked organizational context. The biggest unlock for Anthropic's product managers was plugin stacking, which means layering several plugins in the same session:

- the productivity plugin for personal context and calendar;
- the data plugin for live analytics;
- the sales plugin for customer insights from calls and tickets;
- the product plugin for PRD structure and roadmap methodology.

Stacked, they give Claude organizational context, real usage data, customer quotes and a PRD framework at once.